A researcher outside AI safety and alignment who hopes for free Claude API credits will not currently receive them from Anthropic's researcher program. Even within safety and alignment, the topic must be one that Anthropic regards as high priority. The limit exists because a free program that handles a large volume of requests has to stay sustainable. These are the eligibility boundaries of the External Researcher Access Program, and researchers who fall outside them can still purchase API credits.